"What if someone deletes our start-up script, or I mistype its path? Will Claude Code just carry on without it?" A platform lead asks this before approving a mandatory launcher for her team's mixed fleet.

Claude Code does not fall back to an unwrapped start. When the corporate launcher configured through `CLAUDE_CODE_PROCESS_WRAPPER` (v2.1.208 or later) or the `processWrapper` setting (v2.1.210 or later) can't run, Claude Code refuses to start the process. The same refusal applies when the configured value itself is unusable, and in that case Claude Code reports the reason so she can correct it.

Windows is the exception. The launcher mechanism depends on `exec`, which Windows doesn't support, so Claude Code ignores the variable there and starts processes unwrapped, with only a debug log warning as a signal.